# How to evaluate Level 3 of the Claude Cookbook RAG pipeline and save the results

These Python steps follow the Claude Cookbook guide "Retrieval augmented generation" (July 2024). Level 3 is the stage of the retrieval augmented generation (RAG) system that combines summary indexing with re-ranking by Claude. The full evaluation takes a while and may hit rate limits depending on your usage tier.

**1. Load the database.** Create the summary-indexed vector database and fill it with the summarized documents.

```python
level_three_db = SummaryIndexedVectorDB("anthropic_docs_v3")
level_three_db.load_data("data/anthropic_summary_indexed_docs.json")
```

**2. Score retrieval and answers independently.**

```python
avg_precision, avg_recall, avg_mrr, f1, precisions, recalls, mrrs = evaluate_retrieval(
    retrieve_advanced, eval_data, level_three_db
)
e2e_accuracy, e2e_results = evaluate_end_to_end(answer_query_advanced, level_two_db, eval_data)
```

`evaluate_retrieval` measures the documents that were found. It yields average precision, average recall, average mean reciprocal rank (MRR), F1, and three per-question lists. `evaluate_end_to_end` measures final answers and yields one overall accuracy plus a result for each question. As published, the second call receives `level_two_db`.

**3. Write one row per question.**

```python
import pandas as pd

df = pd.DataFrame(
    {
        "question": [item["question"] for item in eval_data],
        "retrieval_precision": precisions,
        "retrieval_recall": recalls,
        "retrieval_mrr": mrrs,
        "e2e_correct": e2e_results,
    }
)
df.to_csv("evaluation/csvs/evaluation_results_detailed_level_three.csv", index=False)
```

**4. Write the aggregates.**

```python
with open("evaluation/json_results/evaluation_results_level_three.json", "w") as f:
    json.dump(
        {
            "name": "Summary Indexing + Re-Ranking",
            "average_precision": avg_precision,
            "average_recall": avg_recall,
            "average_f1": f1,
            "average_mrr": avg_mrr,
            "end_to_end_accuracy": e2e_accuracy,
        },
        f,
        indent=2,
    )
```

After these steps you have two files. The CSV carries five columns of detail for every question in `eval_data`, and the JSON carries five summary metrics under the name "Summary Indexing + Re-Ranking".